The `cache_control` breakpoint in a Claude cache pre-warm request (a `max_tokens: 0` call that fills the prompt cache early) belongs on the last block shared with the follow-up request. That block is typically the system prompt or the tool definitions. It should not go on the placeholder user message, because the entry would then be keyed to the placeholder and the follow-up request would not hit it.